A fitness tracker's developer asks Claude to change one timeout in a settings file, and three lines change. The home-made code swapped every occurrence of the text it was given.

In the Claude API's text editor tool (`str_replace_based_edit_tool`), the `str_replace` command exists for precise edits: it replaces `old_str` with `new_str`. The application performs the edit, so it should make sure the replacement matches exactly one location in the file, which avoids unintended edits. The match on `old_str` must be exact, including whitespace and indentation.

When several places match, the handler returns an error in the `tool_result` block, which reports the outcome to Claude:

```json
{
  "type": "tool_result",
  "tool_use_id": "toolu_01A09q90qw90lq917835lq9",
  "content": "Error: Found 3 matches for replacement text. Please provide more context to make a unique match.",
  "is_error": true
}
```

Zero matches also calls for an error message. With one match, the application edits the file and reports success.